Oren, an analyst on a finance team, finished the Claude Academy course "Introduction to Claude Tag" and told his manager about it. She leads the group, decides how work gets divided, and asked him what she should study herself. Oren was about to forward her his personal notes.

The course names a next step specifically for the team lead: a course called "Building Effective Human-Agent Teams." Oren sends her that title. For himself and his other teammates, the same list of next resources points anyone to "Tasks to try with Claude Tag in your workspace," "Best practices for working with Claude Tag," and the use cases organized by channel type.